# Directory by Directory: A Zoom Video SDK Linux Project Compared

The project layout in the Zoom plugin's `video-sdk/linux` skill gives three directories distinct roles, and the skill's `CMakeLists.txt` template refers to each one. That template asks for CMake 3.14 and C++17 and finds `glib-2.0` through PkgConfig.

| Directory | What it holds | How CMake uses it |
|---|---|---|
| `include/` | SDK headers under `zoom_video_sdk/` | `include_directories` |
| `lib/zoom_video_sdk/` | SDK and Qt5 libraries | `link_directories`, `BUILD_RPATH`, `INSTALL_RPATH` |
| `bin/` | Build output and `config.json` | `RUNTIME_OUTPUT_DIRECTORY` |

**`include/`** has to appear twice. The skill marks it critical to list both `include` and `include/zoom_video_sdk`, since the nested SDK headers use relative includes for `helpers/`:

```cmake
include_directories(
    ${CMAKE_SOURCE_DIR}/include
    ${CMAKE_SOURCE_DIR}/include/zoom_video_sdk  # For helpers/ relative includes
    ${GLIB_INCLUDE_DIRS}
)
```

**`lib/zoom_video_sdk/`** contains `libvideosdk.so`, the main SDK taken from the SDK tarball, plus `libcml.so` (required), `libmpg123.so` (audio codec) and `cpthost` (host binary). The Qt5 Core, Gui, Network, Qml and Quick libraries sit there too, under names like `libQt5Core.so.5`. The template links against `videosdk`, the GLib libraries, `pthread` and `Qt5Core Qt5Gui Qt5Network Qt5Qml Qt5Quick`, and sets both RPATH properties to this directory.

**`bin/`** receives the built executable. It is also where the skill says to place `config.json`, the session credentials file, whose fields are `session_name`, `token` and the optional password `session_psw`. The `token` value is a JWT produced with Zoom Video SDK credentials from marketplace.zoom.us.